**Q: Invention example in the bio-research plugin's Optimization Function Selection skill? Scores?**

The example is the Foldscope. The Optimization Function Selection skill, part of the scientific-problem-selection skill in the bio-research plugin of Anthropic's knowledge-work-plugins repository, files it under the invention framework with a custom metric. That metric has two axes, labelled "Good" and "People." The Foldscope scores MEDIUM on the "good" axis, with functional microscopy as the reason. On the "people" axis it scores VERY HIGH, because it reaches millions of students globally. "Good" is the X-axis and "People" is the Y-axis in this example.